**Our team is small, and I'm guessing that getting Claude Tag running in our Slack incident channel is a project spread over many work sessions. Is that so?**

Anthropic's description of its "Claude Tag on-call" webinar says otherwise. According to that description, Claude Tag, which is Claude in Slack as a teammate, is set up from settings and can be set up in one sitting. The webinar, scheduled for Oct 15, 2026, was to finish with a setup walkthrough so that attendees could do the same on their own channel the next day. Its agenda also included what admins control.